Shorter product launch timelines and higher partner satisfaction were the findings of a survey of fashion partners at a Korean home shopping operator, according to Anthropic's case study. Inside the company, the quality assurance (QA) team was freed by automation to concentrate on complex cases. These outcomes followed the introduction of Moni, the AI assistant that Lotte Homeshopping powers with Claude.